No paid API calls are needed to replace guesses with measurements when a Claude API application has been keeping its own token records. One question, asked before any ranking on estimates, uncovers them: does the app write down usage for every request? A pasted representative day shows cache hit rate, the split between input and output, and thinking-token spend, and it determines the unit in which each lever's maximum saving may be quoted. The records in question are per-request logs of `response.usage`.